**Claude Console says Anthropic can't check my bucket's setup when I save the workspace. First time using EFS, so what should I try?**

Confirm your selections and save again. For Enterprise Frontier Safeguards (EFS, in beta) customer-owned storage, make sure the bucket is still the one chosen under both storage settings, **Sealed Safety Data storage** and **Safety Case and Transcript storage**. Then retry the save. The same steps apply when the error says nothing more than that workspace settings failed to update. If either error returns after the retry, contact your Anthropic account team.